# Runbook: `finish_reason: "length"` on a structured request to Claude Opus 5.6

**Applies to:** Python jobs that call the Claude API with the OpenAI SDK through the OpenAI SDK compatibility layer and set `response_format` to request JSON that follows a schema.

**Meaning of the alert.** A `response_format` request ended with `finish_reason: "length"`. The JSON may stop partway or be missing entirely. On models later than Claude 5.5, such as Claude Opus 5.6, there is a second reading: the response doesn't match the schema.

**Step 1. Drop the output.** Don't pass it downstream, even if part of it looks usable.

**Step 2. Resend with more room.** Raise `max_tokens` or `max_completion_tokens` and send the request again.

**Step 3. If it ends the same way, stop resending.** Put the prompt beside the schema and confirm that both call for identical keys and values. A prompt asking for a `summary` field that the schema never names is the kind of disagreement to look for.

**Baseline call.** For reference while comparing configuration, this is the minimal Python request without `response_format`:

```python
import os

from openai import OpenAI

client = OpenAI(
    api_key=os.environ.get("ANTHROPIC_API_KEY"),
    base_url="https://api.anthropic.com/v1/",
)

response = client.chat.completions.create(
    model="claude-opus-5-6",
    messages=[
        {"role": "system", "content": "You answer briefly."},
        {"role": "user", "content": "Name a primary color."},
    ],
)

print(response.choices[0].message.content)
```

The client takes the Developer API key from the `ANTHROPIC_API_KEY` environment variable and targets the Claude API endpoint. Messages use the `system` and `user` roles, and the reply text sits at `response.choices[0].message.content`.